The Claude Help Center's "Privacy and legal" collection has three articles about contacts and concerns: "Online Safety Contacts", "Designated point of contact for users in the EU", and "Report a Concern: Australian DIS Standard compliance". The first covers contacts for online safety, the second applies to users in the EU, and the third covers reporting a concern about compliance with the Australian DIS Standard.